**Claude wrote a summary, and the application received nothing readable**

During async tool work on the Claude API, Claude may describe a finished job and then call a tool, for instance `wait`. The application looks for the description among the response's `text` blocks and doesn't find it. On some models this can happen to any text that precedes a tool call: it comes back in a different block type, one that is empty under those models' default `thinking.display` setting. That block type is `thinking`.